Hand-written HTTP calls and homemade response classes have piled up in a .NET app that generates quiz questions for pub trivia nights. Its developer would like to replace them with an official Claude client but does not know what to install.

The Anthropic C# SDK fits: it takes typed parameter objects and deserializes Claude API responses into C# classes. It is distributed through NuGet, the .NET package registry, under the one-word name `Anthropic`, listed at https://www.nuget.org/packages/Anthropic. One command adds it:

```bash
dotnet add package Anthropic
```

The library needs .NET Standard 2.0 or later. Version numbers matter with this name, because `Anthropic` is the official SDK as of version 10+. Releases 3.X and below were the tryAGI community-built SDK, now published as `tryAGI.Anthropic`, and a project that must keep that older client has to point its package reference there.